**Q: I'm brand new to Claude Cowork and a little nervous. Can I make Claude check with me before it starts using some tool or visiting a website it hasn't touched yet?**

Yes. Choose **Manually approve** as your approval mode, which is the Cowork setting that decides when Claude asks before acting. In that mode, Claude asks before using new tools or opening new sites. Once it's selected, the picker shows the short label **Manual**.

On accounts where the message box lists Chat and Cowork separately, the picker is below the message box. The other two modes behave differently: Automatically approve has Claude run on its own and pause if anything looks unsafe, while Skip all approvals never pauses, even for unsafe actions, and can put your data at risk.